A data analyst brought his Claude Desktop data over from an old laptop. His memory worked right away, but his scheduled tasks were switched off, and he suspects a failure.

This is expected on third-party (3P) deployments. Setting `claudeAiImport.enabled` to `true` (default false) lets users import a Claude.ai data export, earlier sessions on the device, or another device's Claude Desktop export, in Settings → Import & export. The user confirms that another device's export is their own.

Memory and some app preferences apply at once. Artifacts other than live artifacts come where users can list and open them, unless that type's setting is off. Tasks, plugins, and skills arrive turned off. Local MCP (Model Context Protocol) servers start when the user adds them in a dialog. Each needs its setting on: `scheduledTasksEnabled`, `userPluginUploadsEnabled`, `skillCreationEnabled`, and `isLocalDevMcpEnabled`.